**Got a 503 from `POST /v1/organizations/users/{user_id}/sign_out` on Claude Enterprise. Retry or give up?**

Retry. This Admin API endpoint, which is in beta, signs a member out everywhere without removing them from the organization. When it answers with 503, repeat the request, and keep doing so until the response is 200. If you're scripting a lost-device response, build that loop in.

Don't put every error in the retry path, though. The endpoint can also return 400 with `cannot_sign_out_primary_owner`, which indicates that the target is someone you can't sign out. Give that response its own branch in your code. The instruction to resend until 200 applies to the 503 case.